**Turning on file copying on Kubernetes, in order**

File copying moves files in and out of Kubernetes sandboxes for the preview Files API of self-hosted Claude Managed Agents. First build every sandbox image, your own included, with the scripts and `ant` version in your release's archive; an earlier image leaves new sandbox pods unable to run any session. Then, from the top directory of the archive for the release you're running:

1. Set `$REGISTRY`, `$TAG` and `$PLATFORM`.
2. Build and push the `cma-filesync` image.
3. Edit each environment's sandbox values file.
4. Upgrade the sandbox chart for each environment.